**What stays the same across platforms when retrieving an agent**

The URL and the authentication for the beta Get Agent endpoint of Managed Agents differ between the Claude API, Claude Platform on AWS and Google Cloud (Anthropic managed). Two header values are identical in the example request for each of the three. The beta value `managed-agents-2026-04-01` is sent in `anthropic-beta`, and the version date `2026-10-21` is sent in `anthropic-version`.

```
anthropic-beta: managed-agents-2026-04-01
anthropic-version: 2026-10-21
```